A DevOps engineer starts Claude Code sessions on company hardware through a small script that passes along only a hand-picked set of environment variables. She wrote the list months ago and wants to know whether it is still complete for an upcoming update.

Her script is a wrapper script for the self-hosted runner. Claude Code 2.1.339 (December 7, 2026) changed which variables such a script must pass on. A fixed list now needs these three:

```
SESSION_INGRESS_URL
CLAUDE_RUNNER_API_BASE_URL
CLAUDE_CODE_RUNNER_FORWARDER_ORIGIN
```

Because her wrapper forwards variables from a fixed list, she should open it and add whichever of the three names is missing. All three are needed, so adding just one or two leaves the list incomplete for 2.1.339.